The `merchant_agent_sdk` console (`merchant-agent/runtime-agent-sdk/main.py` in anthropics/commerce-agents) acts as the approval host when run interactively. After every turn it asks `y/N` about each change that turn staged, and the `apply_change` tool succeeds only for changes approved at that prompt. Two flags alter this. `--no-host-approval` sets `require_host_approval=False`, after which an approval typed into the chat is enough to apply a change. `--once` runs without a prompt to ask on, so any change it stages remains staged.